**Q: I'm new to single-cell work and scvi-tools just told me "X should contain integers". What did I do wrong?**

Your `adata.X` matrix most likely holds normalized data. The scvi-tools data preparation reference in Anthropic's Bio-Research plugin lists normalized data in X as the cause of that message, because scvi-tools needs raw integer counts. Its solution is to pass `layer="counts"`, which points the model at a layer of your AnnData object containing the raw counts.

```python
scvi.model.SCVI.setup_anndata(
    adata,
    layer="counts"  # Specify layer with raw counts
)
```

That layer has to contain real counts. The reference calls it critical to preserve them before any normalization, using `adata.layers["counts"] = adata.X.copy()`. If X already looks normalized, it suggests checking whether `adata.raw` or an existing `counts` layer holds the raw values.